**Where Code sessions can start through an organization's launcher**

The operating system of the machine that runs the session decides whether Claude Desktop on 3P can start Claude Code through an organization's own launcher. Sessions on Windows devices, inside WSL, or on Windows SSH hosts skip it. Sessions on macOS and Linux, whether on the device or on an SSH host, can use it. An organization that already starts Claude Code this way can therefore extend its corporate launcher to Code sessions in Claude Desktop on those two platforms.